"Where did the bot get that?" An editor keeps asking this about a news chatbot, and Tomás, who built it, cannot say. His function hands back the answer and discards the articles that it looked up.

The Claude Cookbook's Python tutorial on building a RAG system with Claude and MongoDB (March 6, 2024) keeps both. In a RAG system, retrieved documents are given to the model as context. The tutorial's `handle_user_query(query, collection)` compiles the retrieved articles into a string named `search_result`, sends it with the query to `claude-opus-5-5`, and returns two values:

```python
response_text = "".join(block.text for block in response.content if block.type == "text")
return response_text, search_result
```

The first value is Claude's generated answer text. The second is the compiled search results string. Tomás unpacks both with `response, source_information = handle_user_query(query, collection)` and prints the answer next to the articles it was based on.